**Questions and answers: Notion's outlook on agents**

Notion built its External Agents feature, which brings Claude agents into the Notion workspace, on Anthropic's Claude Managed Agents. After the launch, Anthropic interviewed Notion product manager Eric Liu. These answers summarize his views.

**What does Notion gain from offering Claude by name?**
Notion chose to present Claude-branded agents in its product. Liu's reasoning was about trust: "The benefit of bringing in Claude is people trust the intelligence of the model and the experience."

**How did Liu expect Notion to change over the six months after the interview?**
He said the interface is becoming more about human beings reviewing the work of agents. He described Notion's position in one line: "We are the translation layer to agents."

**Would the basic structure of Notion change?**
Liu said it would stay. Notion would keep the same primitives, its basic building blocks, around the page and the database.

**What did Notion intend to add?**
The plan he stated was to build a lot more around two things: version control and humans in the loop.

**What question did he see as central?**
Liu put it this way: "how can humans become the reviewers of agentic work rather than directly the doers?" He did not limit the idea to Notion, saying he thinks that paradigm applies to a lot of AI.